**Q: After my laptop woke up and I reconnected, the thread says `running`. That means nothing needs an answer from me, right?**

Wrong conclusion, at least with async tools. In a Claude Managed Agents session that uses them (beta, header `managed-agents-2026-04-01`), a tool call can be waiting on your client while the thread's status is `running`. For the same reason, the latest idle event might not list every call that needs you.

When you reconnect, don't skip the tool calls in the event history. Go through them to work out which ones still lack a result or a confirmation. A client that trusts only the thread status or the latest idle event can leave a call unanswered.